Marisol, who supervises a family law clinic, finished setting up her students' AI tools last week. Today she noticed that one intake question is badly worded, and she would like to fix that one line without another interview. In the legal-clinic plugin from Anthropic's claude-for-legal repository, the `/legal-clinic:build-guide` skill writes its guide, the file that configures the student-facing skills for a practice area, to a well-known path:

```
~/.claude/plugins/config/claude-for-legal/legal-clinic/guides/<practice-area>.md
```

The skill creates the `guides/` directory if needed, so she never had to make the folder herself. The guide is plain markdown and can be edited by hand at any time. For a quick change, editing the file directly is the route the skill suggests. Marisol opens the guide for her practice area in a text editor, rewrites the question and saves it.